Planning a return to an older self-hosted Claude Managed Agents release involves two lookups, and both use the archive of the release you're leaving. For every setting introduced since you upgraded, find its rollback steps in that archive's documentation, and write down each thing you reverse. For release-specific tasks, which belong in the shared preparation regardless of whether you redeploy or restore, read the archive's `CHANGELOG.md`.